**Decision Guide: Matching a Zoom Meeting SDK Electron Symptom to Its Checks**

This guide follows the troubleshooting advice in the Zoom plugin, a partner-built Claude plugin in the anthropics/knowledge-work-plugins repository, for apps built with the Zoom Meeting SDK on Electron. Find the question that matches what you see, then apply the plugin's checks.

*Does a native addon (a compiled module) refuse to load?* Look at whether the Electron and Node ABIs (application binary interfaces) are compatible, rebuild native modules against your Electron version, and make sure the platform binaries actually exist in the package/runtime paths.

*Does the SDK initialize, only for the join to fail?* Make sure the auth callback succeeded before join was called, and check that the meeting number and passcode are correctly formatted. In the start flow, the role and the host-specific fields also need confirming.

*Are callbacks silent, or does a feature only partly work?* Register controller callbacks first and invoke actions afterward. Keep singleton initialization from being duplicated in multiple processes. Then check whether the account type and meeting type support the feature.

*Is raw data unstable?* Use bounded queues and separate the work into workers. Lower the frame sampling rate if the renderer or main process is saturated, and unsubscribe gracefully on leave or cleanup.

Two of these branches involve the order of operations. For a failed join, the plugin wants auth callback success confirmed before join; for silent callbacks, it wants registration done before any action is invoked. Two branches mention processes: the singleton warning concerns duplication across multiple processes, and the frame sampling advice applies when the renderer or main process saturates.